**Questions and answers on `reply_mode` in the Claude Tag Slack workspace resource**

*What does `reply_mode` describe?*
In the `anthropic_beta_claude_tag_slack_workspace` resource of the Anthropic Terraform provider, `settings.reply_mode` describes how Claude takes part in a Slack channel. The modes are `automatic`, `mention_only`, `always_awake` and `thread`.

*Can a workspace be given a reply mode?*
No. The attribute appears in the workspace schema, but only a channel takes a reply mode. An update of a workspace that sends a value is refused, and an update that sends null leaves things unchanged.

*Can a channel's reply mode be removed once it is stored?*
It cannot. A stored mode can be changed to another mode, but it can never be cleared. Sending null to a channel that stores a mode is refused, while sending null to a channel that stores none changes nothing.

*How does a caller get Claude's default behavior, then?*
The caller sends `automatic`.

*Where does the resource show the origin of the reply mode?*
The read-only `sources` attribute reports, for each setting, the settings level that its value comes from. It covers `reply_mode` together with `enabled`, `environment_id`, `guest_policy`, `instructions` and `model`. For the reply mode, `sources.reply_mode` is the channel whenever the channel stores one.

*What does `sources.reply_mode` report when no mode is stored?*
With `include_inherited=true`, which shows the settings that apply in place of only the stored ones, and no stored mode, `sources.reply_mode` is `default`.